**Running Claude Code's own spawned processes through a corporate launcher**

Where Claude Code has to start through a corporate launcher, the processes that it spawns of itself need to pass through that launcher too. Agent view and the background service gained this ability on July 14, 2026, in Claude Code 2.1.208, which sent every Claude Code self-spawn through a required wrapper executable. The control added for it was `CLAUDE_CODE_PROCESS_WRAPPER`.